**Q: I've always estimated 750k words for a million Claude tokens. Does that hold for Claude Mythos 5.2's context window?**

That estimate belongs to older models. Claude Opus 4.7 introduced the current tokenizer, the component that splits text into tokens, and with it 1M tokens corresponds to roughly 555k words, or about 2.5M Unicode characters. Models that came before Opus 4.7 fit about 750k words into the same 1M tokens. For Claude Mythos 5.2's 1M-token context window, plan on roughly 555k words. A 700k-word corpus shows why it matters: it falls under the old estimate but exceeds the current one. All of these word and character counts are approximations.